Helen blocked a plugin's delete tool for her organization, yet a developer saw Claude call it. She had used **Organization plugin settings**, on the **Plugins** page under **Organization settings > Desktop 3P** in the Enterprise Admin Console. Normally that works in Claude Code in the terminal: on a plugin's MCP server with the matching **Server name**, Claude can't use a tool set to **Blocked**, and Claude Code asks before using a tool set to **Ask each time**. In Helen's case, **Managed MCP servers** on the **Connectors** page had an entry with the same name. When that happens, Claude Code uses only that entry's **Tool policy**, even if the entry has none. Her fix is to set **Blocked** and **Ask each time** in the **Tool policy** of the **Managed MCP servers** entry.